**Quickstart stack and Helm charts: workers included**

The quickstart stack and the Kubernetes Helm charts for self-hosted Claude Managed Agents each create an environment and run its workers. The quickstart environment is named `compose-sandbox`, and the Helm one is named `default`. Workers of your own are needed only when these fall short. In that case, run them as for self-hosted sandboxes, with the same `ant beta:worker` commands and SDK workers. Webhook-triggered workers are the exception, since a self-hosted server sends no webhooks.